A forum moderator named Devraj dislikes a rival community and has been filing one complaint after another about its members' shared Claude conversations, though none of them contains anything objectionable. He wonders whether flooding the reporting channel carries any consequence.

It can. Anthropic reserves the right to suspend the processing of notices for users who frequently submit notices that are manifestly unfounded, so Devraj's later reports may stop being handled. A parallel rule covers the people who supply content: Anthropic reserves the right to suspend Claude users who frequently provide manifestly illegal content. Both conditions turn on frequent behavior and on the problem being manifest, meaning plainly illegal content or plainly baseless notices. Anthropic provides a warning before suspension, so Devraj would be warned before the processing of his notices was suspended.